Two runs over the same set of support tickets disagree, or a phase sits open and no worker thread ever appears. Either symptom in Claude Managed Agents (beta) points to the plan that the agent authored for the run. A recent edit to the agent's system prompt is a further reason to look, specifically at the first run that follows the edit. The document to request in these situations is the dynamic workflow, which the agent prints in a paid turn once the work is done.